**Scope of the Claude Platform IP allowlist (beta)**

This list of trusted IP ranges applies to:

- the Claude Console UI
- specific Claude API endpoints, such as Messages and Files
- specific Claude Managed Agents endpoints, such as Sessions
- the Admin API and the Compliance API, with a key that covers only this organization

It doesn't apply to Claude in Amazon Bedrock, Claude Platform on AWS, Claude Models on Google Cloud, or Claude in Microsoft Foundry.